Mirela, an IT administrator, has been handed a key to look up role details for her organization. The key sits in an environment variable on her laptop, and she is unsure which header should carry it.

The call she needs is the Claude API's Get Compliance Role endpoint, `GET /v1/compliance/organizations/{org_uuid}/roles/{role_id}`. Anthropic's example request for it authenticates with a compliance API key sent as a bearer token, meaning the word `Bearer` followed by the key in the `Authorization` header:

```bash
-H "Authorization: Bearer $ANTHROPIC_COMPLIANCE_API_KEY"
```

The endpoint also lists an `x-api-key` header, but that one is optional, and the example does not use it. Mirela follows the example: she stores her key in `ANTHROPIC_COMPLIANCE_API_KEY` and keeps the double quotes around the header so the shell expands the variable into the key's value.